The head of a private equity deal team has two veteran partners whose judgment wins deals, but they can look at only a fraction of the companies that cross their desks. According to Anthropic's guide "The AI investment firm," a firm like his already has an edge in three places: its proprietary data, its house methods, and the judgment of its senior people. The constraint is that senior people only have so many hours. The guide's answer is for them to write down how they work. When they do, it says, Claude can apply their methods to more names, deals, and decisions than they could cover alone, and it can draw on more sources for each one. For this team, the first step is getting the two partners' approach into writing.